An engineering manager at a travel booking site notices that whoever is on call pastes the same paragraph into each incident: here is the runbook, please look into this alert. People forget, and the wording drifts from one person to the next.

Claude Tag supports a standing responsibility, which is a job given to Claude once and kept for the channel. The manager writes a single instruction describing the on-call job and pointing to the runbook, then sends it as a new message in the on-call channel. Claude saves it for that channel and, from then on, investigates each paging alert that tags it. Nobody repeats the request per incident. For Claude to respond without a person tagging it, proactive replies must be on and the alert integration must include @Claude.